**Agenda: call with the Anthropic account team before adopting EFS**

Purpose: settle open points about Enterprise Frontier Safeguards (EFS), currently in beta, before anyone accepts the terms. Each item gives the rule and the question it raises.

**1. Programs we already use.** EFS can't be combined with some Anthropic access programs, though it can run alongside the Cyber Verification Program. An organization with HIPAA readiness turned on can't get EFS at all. *Bring:* a list of the programs that each of our organizations uses.

**2. Who will use it.** EFS is restricted to an organization's internal use unless Anthropic approves the company to offer it to customers. If we ever do that, different Access Transparency rules apply, solely in the organization carrying customer traffic. *Ask:* whether our roadmap needs that approval.

**3. Access Transparency status.** This feature records Anthropic personnel access to the data it covers, and it stays on once enabled. For our workspaces on Claude Platform on AWS, it turns on one workspace at a time, when EFS is turned on for the workspace or a customer-managed key is attached to it. *Ask:* which of our organizations and workspaces have it today.

**4. Program requirements.** The Verification Portal can ask us to confirm that we will respond to Anthropic's alerts within 48 hours, report back within 7 days, and use phishing-resistant multi-factor authentication. *Ask:* what each requirement covers, since the account team or Anthropic support can clarify that before we accept.